**Q: I'd like a script that follows incident events from my MCP server live. How do I tail them, and will the script know when the feed ends?**

Use `events/stream <name> [key:=value…]` in `mcpdo`, the MCP Inspector's experimental connection client. It opens a push subscription on the connection:

```bash
mcpdo @my-server events/stream incident.created
```

It writes one line per message (`subscribed`, `active`, `event`, `gap`, `error`, `reconnect`) until you press Ctrl+C. If the server ends the subscription, the last line is `terminated`, with the reason, and the command exits, so a script reading to EOF sees the end. Pass `--cursor` to resume from a position.

This requires the Events extension, defined for the 2026-07-28 protocol and later, so connect with `--era modern` to a server that advertises it.